**Finding out what Claude does on its own in a channel**

Devon has just inherited a data team and its Slack channel. Claude posts a report there every week, and he has been scrolling through old messages to work out what else it was set up to do.

In Claude Tag (Claude working in Slack), this standing work is called routines: the scheduled jobs, watched channels, and other standing work Claude runs in a channel. Devon lists them by sending this in the channel:

```text
@Claude !scheduled
```

Claude replies in the thread with the routines set up there. The list covers only that channel's routines. If a longtime teammate suggests `!routines`, that is the command's earlier name and it works the same way. The command doesn't work in a Slack Connect channel, one shared with another company, and the available commands can differ by workspace.